Before a release, a team building a hotel-booking chatbot wants its Claude API calls to land on a test server, and its build machine can reach that server only through a proxy. Two things need changing together: where requests go, and the route they take.

In the Anthropic Python SDK, both are set when the client is constructed:

```python
from anthropic import Anthropic, DefaultHttpxClient

client = Anthropic(
    base_url="http://my.test.server.example.com:8083",
    http_client=DefaultHttpxClient(proxy="http://my.test.proxy.example.com"),
)
```

`base_url` names the server that receives the requests, here a test host on port 8083. `http_client` replaces the HTTP layer, and `DefaultHttpxClient` takes the proxy address through `proxy`. The team uses `DefaultHttpxClient` rather than a raw `httpx2.Client` because it keeps the SDK's default timeouts and connection limits. If the team prefers to keep the server address out of the code, the `ANTHROPIC_BASE_URL` environment variable sets it as well.